**Q: Am I right that the user join and leave callbacks in the Zoom Video SDK hand you a list of users rather than a single one?**

Yes. In the Zoom plugin's Linux Video SDK session-join example (anthropics/knowledge-work-plugins), both `onUserJoin` and `onUserLeave` receive an `IZoomVideoSDKUserHelper*` and an `IVideoSDKVector<IZoomVideoSDKUser*>* userList`. The two handlers in `BotDelegate` follow the same pattern. They return early if `userList` is null, loop from 0 to `userList->GetCount()`, fetch each entry with `userList->GetItem(i)`, null-check it and read `getUserName()`.

```cpp
if (!userList) return;

int count = userList->GetCount();
printf("[EVENT] %d user(s) joined\n", count);

for (int i = 0; i < count; i++) {
    IZoomVideoSDKUser* user = userList->GetItem(i);
    if (user) {
        printf("  User: %s\n", user->getUserName());
    }
}
```